**Worked example: following a language-tutor chat through the Claude prompt cache**

A language-tutoring app calls the Claude Messages API from the Python SDK and resends the whole lesson with every request. Prompt caching lets the API resume from a stored prefix of that prompt. A cache breakpoint is a `cache_control` field placed on a content block, and this app uses two of them with the default 5-minute lifetime. The request for the second turn looks like this:

```python
client = anthropic.Anthropic()

response = client.messages.create(
    model="claude-opus-5-6",
    max_tokens=1024,
    system=[{
        "type": "text",
        "text": "...long tutoring guidelines",
        "cache_control": {"type": "ephemeral"},
    }],
    messages=[
        {"role": "user", "content": [
            {"type": "text", "text": "How do I greet someone in Italian?"}]},
        {"role": "assistant", "content": "Say 'buongiorno' during the day."},
        {"role": "user", "content": [{
            "type": "text",
            "text": "And in the evening?",
            "cache_control": {"type": "ephemeral"},
        }]},
    ],
)
print(response.usage.model_dump_json())
```

On turn one, the greeting question carried the marker. On turn two, the marker sits on the final block of the final message, and the greeting question has none. Dropping the old marker loses nothing: a request sent within 5 minutes still reads that block from the cache and refreshes its lifetime. The system finds the longest sequence of blocks it cached earlier and uses it automatically, so the lesson so far is not processed again.

The printed usage divides the prompt three ways. `cache_read_input_tokens` holds the conversation up to the previous turn. `cache_creation_input_tokens` holds the new assistant turn and the new user turn. `input_tokens`, which counts the new user message, is minimal.

Suppose the student then walks away for ten minutes. After more than 5 minutes without use, the tutoring guidelines may have been evicted. Because the system block keeps its own `cache_control`, the student's next request adds the system message back to the cache.